**Q: I ran `/autofix-pr` in Claude Code and it wouldn't start, saying my repository "can't be cloned in the cloud." What triggers that?**

You started a cloud session from your local repository, which is what `/autofix-pr` does, and one of two conditions holds: no GitHub account is connected to your Claude account, or the connection has expired. In either case Claude Code refuses the launch and prints:

```text
GitHub isn't connected to your Claude account, so this repository can't be cloned in the cloud. Run /web-setup to connect with your GitHub CLI login, or connect on the web at https://claude.ai/connect-github
```

Because an expired connection produces the same wording, you can see this message even if you connected GitHub in the past.